Between sessions at Anthropic's conference, a freelance designer sees someone slumped against a wall looking distressed and hesitates, unsure whether it is his place to do anything. The Code with Claude Code of Conduct asks him to tell conference staff. Participants are expected to be mindful of their surroundings and of fellow participants, and to alert staff when they notice a dangerous situation or when they or someone else is in distress. This is one of four expected behaviors. The other three are to treat all participants with respect and consideration, refraining from discriminatory or otherwise inappropriate behavior and speech; to comply with all requests from conference staff and venue personnel; and to respect the intellectual property and confidentiality designations of all sessions and materials. If a staff member then asks him to step back, the expectation to comply with requests applies.